A developer on Claude Platform on AWS who wants Claude to script its tool calls inside a code execution container has fifteen models to choose from. The choices are Claude Haiku 5.5; Claude Sonnet 4.6, 5, 5.5 and 5.6; Claude Opus 4.5, 4.6, 4.7, 4.8, 5, 5.5 and 5.6; and Claude Fable 5, 5.1 and 5.2. Each of them supports programmatic tool calling through the Messages API on that platform.